**How does Terraform know about my `ant` login?** Total beginner. A coworker said to run `ant auth login` and then just use the Anthropic provider. It feels like a step is missing, something that points one tool at the other.

No step is missing. Each `ant auth login` makes its profile the active profile, and the Anthropic Terraform provider finds the active profile with no environment variable to set. What can get in the way is a variable you already have. The provider looks for a Claude API credential in a fixed order, and a variable earlier in that lookup order, such as `ANTHROPIC_API_KEY`, wins over the login. If your shell exports one, unset it before you run Terraform.